**Q: MDN connector for Claude: just a search tool?**

No, search is one of three. The MDN Claude Connector, listed in the Claude marketplace under the name MDN, offers these tools:

- `get-compat`
- `get-doc`
- `search`

That list is the complete set shown on the connector's marketplace page. For context on what the connector covers, its listing calls it the official MDN Claude Connector and says that it provides up-to-date search and retrieval of MDN's web platform documentation and of Browser Compatibility Data. Its stated scope therefore includes retrieval as well as search, and it extends to browser compatibility data in addition to the documentation.